**Worked example: one lab result from source document to locked database**

The clinical-trial-protocol skill in Anthropic's anthropics/healthcare repository describes, for protocol Sections 10.7 and 10.9, how trial data is recorded and checked. Suppose a participant's visit produces a lab report.

1. **The original record.** The lab report is a source document, which the skill defines as an original record of clinical findings, observations or activities. It must be contemporaneous, original, accurate and complete, legible, attributable (signed and dated by the person performing or recording the procedure) and traceable to the participant by subject ID.

2. **Entry.** Site staff transcribe the value into the electronic case report form (eCRF) through a secure web browser with role-based access. The protocol names the system, for example Medidata Rave or REDCap, or states "TBD". The entry deadline is a placeholder, with 3-5 business days after the visit as the example.

3. **Verification.** In source data verification (SDV), the monitor compares the eCRF entry with the lab report for accuracy, completeness and consistency. If the value is a key data point (primary endpoint, serious adverse events, eligibility or informed consent), it falls under 100% SDV. Otherwise it falls under targeted SDV, performed on a sample of participants.

4. **Query.** Missing or inconsistent data triggers an automated query from the system, and the monitor can raise a manual one. The site corrects the value or explains it within the response deadline, another placeholder whose example is 5 business days. The monitor or data manager then closes the query after review.

5. **Lock.** The database, which underwent user acceptance testing before go-live, is locked for analysis only after all queries are resolved and monitoring is complete.